Testing only whether `efs` (Enterprise Frontier Safeguards) exists in a user profile's `programs` field would pass for every end customer on Claude Platform, since each user profile has the full set of program keys. The real test looks at the value. It must be an object, and an object showing `pending` or `rejected` means the Anthropic program does not apply. The program applies when the object's `status` is `active`, as in this shortened fragment:

```json
{
  "efs": { "status": "active" }
}
```